**A conversation buried under search results**

Tomás has inherited a large legacy codebase. Each time he asks Claude Code how a module is wired up, pages of file contents and search output pile into the conversation. He never looks at that output again, and the session is running short of room.

A subagent solves this. In Claude Code, a subagent is an isolated worker with its own context. It may read dozens of files or run extensive searches, yet the main conversation receives only a summary, and its work doesn't consume the main context.

Three conditions point to a subagent: you need context isolation, the context window is getting full, or the intermediate work doesn't need to stay visible. Tomás meets at least two of them, so he has Claude hand the module investigation to a subagent and keeps only the findings.